Attaching a memory store to a session calls for the store's unique ID, a string shaped like `memstore_...`. A store's name doesn't have to be unique in a workspace, whereas this ID is unique. In a configuration for the Anthropic Terraform provider the value cannot be set, only read, and it is exposed as the `id` attribute of the `anthropic_beta_memory_store` resource.